"Editor" access for someone invited by email (beta) from outside your organization to a Claude artifact comes with limits. The person can invite others, but can't delete the artifact, and their uploads are restricted to images and videos. Parts of the artifact that use Claude or your connectors don't work for them. Docs are the exception: people invited to a doc can ask their own Claude to work on it.